For billing purposes, the speed note that the API inserts into Claude Opus 5.6's system prompt is free: its text, which gives the model's approximate writing speed, isn't charged. Capacity is treated differently. The note counts toward the context window, and it counts toward a task budget if one is in use. It can also surface in output, because Claude Opus 5.6 might mention its speed or repeat the note.